**Checklist, please: what must be in place before starting Okta-to-Claude API federation?**

Workload Identity Federation, which lets a workload exchange an Okta-issued JWT for a short-lived Anthropic access token, has three practical prerequisites:

1. Your Okta organization has API Access Management enabled. Custom authorization servers require it, and the federation requires a custom authorization server.
2. You hold permission in the Claude Console to create service accounts, federation issuers and federation rules for your Anthropic organization.
3. The workload can request a token from Okta's `/v1/token` endpoint and can reach `api.anthropic.com`.

Familiarity with those three Console resources (service accounts, federation issuers and federation rules) is also expected before you begin.